An engineering lead at a small game studio is about to accept a large change from an intern who leaves in two weeks. The code runs. Her question is whether the rest of the team will be able to understand and modify it afterward.

The code-review skill in Anthropic's Engineering plugin, found in the repository anthropics/knowledge-work-plugins, treats this as maintainability, a review dimension alongside security, performance and correctness. Five items make up the maintainability dimension: naming clarity, single responsibility, duplication, test coverage, and documentation for non-obvious logic.

She runs `/code-review` on the intern's pull request URL. She includes the intern's tests as well, because one of the skill's tips says that including tests gets test coverage and quality checked too.